Priya has built Flutter apps for a tutoring company for years, and her next ticket is to add live video lessons with Zoom. Before reading any method names, she wants to know what style of interface she will be programming against.

The SDK Architecture Pattern page in the video-sdk skill of the partner-built Zoom plugin, kept in Anthropic's knowledge-work-plugins GitHub repository, answers in one line: the Zoom Video SDK "Flutter wrapper exposes helper-centric APIs and event constants."

That gives Priya two things to learn. The first is the set of domain helpers, such as those for audio, video and chat, whose async methods her code invokes. The second is the set of `EventType` constants used by the event channel, `ZoomVideoSdkEventListener`. Her app makes calls through helpers and updates its UI from the event payloads.